# Control and visibility when the bucket is yours

A bucket in your own cloud account changes who holds workspace data and who can observe access to it. Enterprise Frontier Safeguards (EFS) calls this arrangement customer-owned storage. EFS is a beta offering, made available under the agreement you have with Anthropic. The Internal use only terms, the Commercial Terms of Service, and the Service Specific Terms are examples of such agreements.

**Custody.** Claude Platform on AWS states the principle directly: with EFS you bring the storage and you store the data. Your access policies govern it and your audit logging covers it. Anthropic deletes prompts and responses promptly after two things have happened, namely that the relevant response was generated and that the prompts and responses were written to your bucket.

**Visibility.** When the bucket is on Amazon S3, Anthropic's access comes from roles that you created. Each assumption of one of those roles by Anthropic leaves a record in your account's logs, and AWS CloudTrail is where those calls appear.

**Revocation.** Anthropic's access can be withdrawn by you. The cost falls on workspaces that write Sealed Safety Data, the category made up of prompts, responses, and model reasoning encrypted in Anthropic's format. Requests in an affected workspace may be refused until access is back in place. Both Amazon S3 and Google Cloud Storage have a "Stop using your bucket" procedure for removing access, and its steps are to be followed in sequence.